When a patch reviewer in the Claude Security plugin for Claude Code has to mention a credential, for instance while describing an attack path that reaches one, it identifies the credential by location. The reviewer gives the file and the line where the credential appears and never writes out the value itself. This instruction is the final sentence of the patch review brief, found in the plugin at `skills/claude-security/specs/patch-review-brief.md`.